Setting a geo pin, reading it back and revising it all go through the agent's `model` object in the Claude Managed Agents beta. This Python SDK example pins a `claude-opus-5-6` agent to US inference and prints the value from the response:

```python
agent = client.beta.agents.create(
    name="Geo-pinned assistant",
    model={
        "id": "claude-opus-5-6",
        "inference_geo": "us",
    },
    system="You are a helpful assistant.",
)

print(f"Inference geo: {agent.model.inference_geo}")
```

A later agent update that supplies `model` can alter the pin or remove it. The attribute that shows the pin on the returned agent is `agent.model.inference_geo`.